When a teacher names a topic but no standard code, Claude still has to find a standard. The `k12-lesson-plan-creation` skill in anthropics/k12-teacher-skills handles this by sending several topic words or phrases to the Learning Commons Knowledge Graph. One hit in a standard's description is enough for a match; all terms need not appear. Claude picks the closest entry in the `standards` array and may reuse its `code`, or the parent prefix, to search for related standards. The call is `find_standard_statement(keywords=["<word or phrase>", "<word or phrase>", …], academicSubject="<subject>")`, with `keywords` given as a list.